The Claude Tag API offers four operations on the credentials inside a Claude Tag Bundle: add, read, update and delete. Those credentials are what Claude uses to call outside services, such as a billing API, while working from Slack. Because the operations are available over an API, an organization's own systems can do the work, so a pipeline or a secrets manager can add credentials and rotate their secrets. The API is in beta under the header `experimental-claude-tag-2026-10-21`, and only Claude Enterprise organizations have access to it.